**How to use linked billing in Cosmos by Harness**

Cosmos by Harness is a "Software factory platform" in the Claude Marketplace on claude.com, labeled "Powered by Claude". Its listing presents it as a software factory that carries engineering work from ticket to production, with autonomous agents and humans in the loop. Those agents run on Claude and are grounded in your own codebase, tickets and software delivery knowledge. The product supports linked billing, a beta feature under which Anthropic bills you for the Claude usage that takes place in Cosmos by Harness.

1. **Check who bills your organization.** The condition for linking is that Anthropic bills your Claude Platform organization directly.
2. **Link the organization.** If the condition is met, you can link your Claude Platform organization in Cosmos by Harness.
3. **Expect the Claude charges from Anthropic.** Once the organization is linked, Anthropic bills you for the Claude usage in Cosmos by Harness.
4. **Choose how to pay.** You can use an existing Anthropic commitment, or you can pay as you go.
5. **Review any credits that you planned to spend.** The listing warns that some credits can't be used.
6. **Budget for the subscription on its own.** Any subscription that Cosmos by Harness charges is billed separately.

In practice, linking affects the Claude usage only. A team that links its organization and draws on an Anthropic commitment for Claude usage would still be billed separately for any Cosmos by Harness subscription.